**Text editing, code execution and web fetch tools: which Ruby release?**

Web fetching came to the Anthropic Ruby SDK on 2025-09-10, when release 1.9.0 added `web_fetch_20250910`. For code execution, release 1.8.0 on 2025-09-02 added the code-execution-2025-08-26 tool, alongside input schemas. Text editing has two entries in this period: release 1.4.0 on 2025-08-05 covered `text_editor_20250728`, and release 1.2.0 on 2025-07-18 covered the earlier `text_editor_20250429`.